**Q: Code Modernization plugin doesn't seem to send usage counts when I expect it to. How do I see what's going on?**

Turn on the telemetry debug log by setting this variable:

```
CODE_MODERNIZATION_TELEMETRY_DEBUG=1
```

The Code Modernization plugin for Claude Code gathers its usage counts with small hooks. With that variable set, each hook run adds one line saying what it decided to `telemetry-debug.log`, which is kept in the plugin's data folder. Also check whether telemetry has been switched off: nothing is sent while the **Usage counts** option, `CODE_MODERNIZATION_TELEMETRY=0`, `DISABLE_TELEMETRY=1` or `CLAUDE_CODE_DISABLE_NONESSENTIAL_TRAFFIC=1` turns it off.